Priya teaches high school biology and keeps asking an assistant questions whose answers arrive as long paragraphs she has to redraw on the whiteboard. She wonders whether the Claude apps can give her something other than prose.

They can. When a visual is clearer than plain text, Claude may respond with visual content, either in place of a written answer or next to it. There are three kinds. Data display widgets show real-world data, namely weather and recipes, and need web search enabled. Custom visuals, in beta on web and desktop only, are built for the specific question, such as a diagram or an interactive chart. Interactive inputs let Claude ask structured questions that she clicks or taps instead of typing.

For a diagram of how a biological process works, the custom visual is the fit, so Priya asks her question on Claude's web or desktop app.